Before a long train ride, a backend developer wants to find Anthropic's learning material on building MCP servers, and she would like to know in advance which pages contain video. So far she has been guessing at URLs and opening tabs one by one.

The `search_academy` tool of the Claude Academy connector does this lookup. It performs a keyword search over courses, lessons, tutorials, and use cases on Claude Academy, Anthropic's free learning site. The search can optionally be narrowed to a single kind of content or a single product. Results come back ranked, each with a link, and they indicate which pages include video.

With the connector enabled, she can type: "Search Claude Academy for courses about building MCP servers and give me the links." The video notes then tell her which results to save for a better connection.